"No text is to be entered in this section; rather it should be included under the relevant subheadings below." That italic line accompanies many headings in a clinical trial protocol template and marks a part to be left blank. Other italic passages explain what content belongs in the protocol. All such passages, and any footnotes attached to them, are meant to be deleted. The template calls them instruction/explanatory text, and it is the file `FDA-Clinical-Protocol-Template.md` in the clinical-trial-protocol skill of Anthropic's anthropics/healthcare repository.